When an administrator turns efficient mode for unified Chat and Cowork on or off, the Compliance API logs it under a name that does not mention efficiency: `org_model_low_agentic_mode_updated`. Switching the model router for unified Chat and Cowork on or off appears as `org_model_router_updated`. Changing a default model setting appears as `org_model_default_updated`. All three cover changes for a whole organization or for a role, and they can be selected with `activity_types[]` on `GET /v1/compliance/activities`.